**Q: So here's my setup: a tutoring bot on Microsoft Foundry hosted on Anthropic, with some sessions on Sonnet and the quick ones on Haiku. Sessions run for ages. Can both kinds be condensed into a summary when I decide?**

They can, provided the versions match. Look at on-demand compaction, a beta Messages API feature: you send the conversation with the `compaction` parameter and the `compact-2026-09-04` beta header, and the response is one summary block that stands in for those messages afterward. On Microsoft Foundry (hosted on Anthropic), the supported Sonnet models are Claude Sonnet 5.6, Claude Sonnet 5.5, Claude Sonnet 5, and Claude Sonnet 4.6. The one supported Haiku model is Claude Haiku 5.5. Claude Models on Google Cloud, both Anthropic managed and Google managed, support those same five.